"Making Claude a better electrical engineer," Anthropic's December 12, 2025 article on its work with Diode Computers, named three common failure modes in auto-generating circuit board reference designs. The first was missing nuances from the datasheet about how circuits should be configured. The second was misinterpreting reference schematic images. The third was misunderstanding or misusing Zener, the language Diode develops for describing printed circuit board schematics.